**Q: As I understand it, merging `.claude/approvals.yml` is what switches Claude Approvals on. So if I disable it for our whole organization, can any developer bring it back by merging that file?**

No. Committing a policy file at `.claude/approvals.yml` on a repository's default branch normally turns on Claude Approvals, the check that reports who still has to approve a pull request. After Approvals is turned off for the whole Claude organization, however, it stays off even when a policy file merges later.

The organization-wide switch is **Block globally**, in the **Approve** row at **Organization settings > Claude Ship**, and it takes an Owner role or the Claude Ship Admin permission. It keeps any policy file from starting billing. To turn Approvals back on, click **Allow policy files** in that row.